An IT administrator, Beatriz, is writing onboarding steps and wants staff to register the official catalog of Claude Code add-ons. She guesses that it lives at `marketplace.anthropic.com`, tests that address, and Claude Code rejects it.

Using `marketplace.anthropic.com` as a source fails with `Invalid marketplace source format` or `That isn't a marketplace source`. A marketplace is a catalog that Claude Code installs plugins from, and the source for the official one is `anthropics/claude-plugins-official`. Inside a Claude Code session, the command to add it is:

```text
/plugin marketplace add anthropics/claude-plugins-official
```

From the shell, the same source goes into the `claude plugin marketplace add <source>` command:

```shell
claude plugin marketplace add anthropics/claude-plugins-official
```

Beatriz replaces the guessed address in her onboarding steps with this source.